**Same product, different apps: how Inference hooks separate them**

Claude Code can be used from a command-line tool or from a desktop app, so knowing the product does not tell an AI security server which kind of app is involved. Inference hooks, a Claude Enterprise feature that asks your server for allow or deny verdicts, report the two things separately. The product goes in `source.application` and the app kind goes in `source.client`, both inside the frame's `source` object. Treat the pair as advisory metadata and not as a boundary of trust.